# Lookup index: signals that can mean a Claude schema enforcement failure

Models later than Claude 5.5 can end a structured output that doesn't match its schema with `stop_reason: "schema_enforcement_failed"`. Some helpers, platforms and features show another signal. Each entry below starts from what a developer sees.

**`pydantic.ValidationError` (Python) or `AnthropicError` (TypeScript).** `client.messages.parse()` raises it when the JSON is cut short, without naming the stop reason. A stream helper with an output format does the same, and a tool runner with an output format can raise it too. Catch it, or call `client.messages.create()` and inspect the stop reason before parsing.

**`parsed_output` is `None` (Python) or `null` (TypeScript).** The response's `content` held no `text` block. Read the stop reason before reading this field.

**A 400 saying "the response could not be completed to match the schema."** This is how Amazon Bedrock reports the failure for JSON outputs.

**A Bedrock stream that ends with an error.** The cause can be the same, although the error might not say so.

**`finish_reason` is `length`.** OpenAI SDK compatibility uses this value for the schema failure and for the token limit alike.

**A batch result of type `succeeded`.** Batch results give this type to a request that failed schema enforcement, so the type alone doesn't show that the JSON is usable.

**Fewer strict tool calls than expected.** The mismatched call and every later call are left out, while earlier ones can stay. Apart from some exceptions, a Python or TypeScript tool runner doesn't execute the ones that stay.

**A tool block that never closes, or partial `input`.** On a stream, the mismatched call's block can stay open. A Python or TypeScript stream helper's final message can end with a `tool_use` block whose `input` is incomplete.